**Q: I thought the Ontora connector only had campaign and report tools. Is there nothing for the organization itself or my own account?**

There is. The Ontora connector for Claude includes two tools named for organization information, `get_organization_entity` and `resolve_organization_names`, and three for account information: `get_profile`, `get_my_permissions` and `list_connected_workspaces`. The account tools sit alongside the way the connector is set up: you sign in with your Ontora account, select the workspaces to connect, and your access follows your workspace membership and permissions. On the organization side, Ontora's marketplace listing says users can find relevant people, teams and processes and explore how they relate.